**Q: Half of our developers use a different OS and shell, and every repo has its own CLAUDE.md. That must be what breaks system prompt caching in our Agent SDK sessions, right?**

No. In Claude Agent SDK sessions, CLAUDE.md content (your project's instruction file) has no effect on the system prompt cache, and neither do environment details such as the working directory, platform, shell, and OS version. Claude Code delivers all of these in the conversation, so they are not part of the system prompt. With the `claude_code` preset, the value to look at is the auto memory location. The preset embeds it in the system prompt, and by default it differs across users, machines, and checkouts.